**I need test cases for a Claude API client that sends `speed: "fast"`. What are all the ways such a call can end?**

Cover three main results and one oddity. On a model that supports fast mode (Claude's higher output speed setting), such as Claude Opus 5.5, a request that runs at fast speed comes back with `usage.speed` set to `"fast"`. A model without fast mode support produces an error. Going over fast mode's rate limits, its ramp limits (which can trigger after a sharp jump in usage) or its capacity yields a `429` or `529` error.

The oddity is Claude Opus 4.6. It lacks fast mode, but with the `fast-mode-2026-02-01` beta header the call succeeds at standard speed and reports `"standard"`. On Claude Models on Google Cloud (Anthropic managed), that same call gets a `400` error even with the header.